# Design note: a working setup for watching usage in Claude Code

**Goal.** A developer wants to see context and usage figures easily, hide timing messages, and type less. Every choice below rests on a January 2026 Claude Code release.

**Context window.** The status line shows how much context is left. Version 2.1.6 (January 13, 2026) added two fields to status line input for easier context window display:

```text
context_window.used_percentage
context_window.remaining_percentage
```

**History over time.** For a longer view the developer opens `/stats`. Pressing `r` there cycles through Last 7 days, Last 30 days and All time, a date filter that 2.1.6 also introduced.

**Plan usage.** Inside VS Code, the `/usage` command displays current plan usage. It was added for VS Code in 2.1.14 (January 20, 2026), three days before 2.1.19 enabled session forking and rewind there for all users.

**Timing messages.** Lines such as "Cooked for 1m 6s" report turn duration, and the developer hides them with `showTurnDuration`, a setting from 2.1.7 (January 14, 2026). Search in `/config`, added in 2.1.6, filters settings quickly. The Updates section that `/doctor` gained in 2.1.6 reports the auto-update channel and the stable and latest npm versions.

**Less typing.** Repeated shell commands go through bash mode (`!`), where 2.1.14 let a partial command plus Tab complete from bash command history. Comments on an action can go in the permission prompt itself, because 2.1.7 added feedback when accepting such prompts.